The `idle` status follows a `user.interrupt` in Claude Managed Agents (beta), with one exception: a workflow run can keep the session `running`. An interrupt ends no workflow run, so when runs are open, also send a `user.message` that asks the agent to stop them. The status matters because a running session can be neither archived nor deleted. Once it is `idle`, archiving keeps the history and blocks new events, while deleting permanently removes the record, events and sandbox. These steps apply on Claude Models on Google Cloud (Anthropic managed), where revoking Google Cloud access stops no session.